A team reviewing a plan to continue paused Claude turns needs one technical value and two legal references. The legal references are the team's agreement with Anthropic (such as the Commercial Terms of Service) and the section of the Service Specific Terms titled Beta Services, which applies because the capability is in beta. The technical value is the beta header `resumption-2026-10-08`, which belongs to the feature named Resumable Messages.